A login screen can stall a browser task that Claude is carrying out for a user. To keep that from happening, Claude can now sign in partway through the task with logins that the user has stored in 1Password. The feature that makes this possible is the 1Password integration for Claude, which Anthropic introduced as a Mac beta on July 16, 2026.